A university research-computing technician named Hanne has learned that her administrator key won't work for managing the identity setup of her lab's Claude organization. Her question is where the correct credential comes from.

The Claude API's federation issuer and federation rule endpoints, listed in Anthropic's beta reference, require an OAuth access token with the `org:admin` scope. That token has two origins. The first is this login command:

```
ant auth login --scope org:admin
```

The second is a workload identity federation (WIF) rule. A token from either origin meets the requirement as long as it carries the `org:admin` scope. Hanne runs the command and uses the resulting token for calls under `/v1/organizations/federation_issuers` and `/v1/organizations/federation_rules`, where Admin API keys are not accepted.